**Is there a way to work with my dbt project from inside Claude?**

Yes. The Claude marketplace has a dbt plugin, listed at claude.com/marketplace/plugins/dbt under the tagline "Explore, query, and build with dbt projects." According to that listing, the plugin lets you discover, query, run and manage your dbt projects directly from Claude. The listing page offers an "Add to Claude" button, and it names the tools the plugin provides, among them `execute_sql`, `query_metrics`, `get_all_models` and `get_lineage`.